A restaurant-ordering kiosk company has replaced its old menu-translation job, but the job's key is still active under a vague label. The developer wants the retirement script to switch the key off and relabel it without a visit to the Claude Console.

One Claude Admin API method does both. In the Python SDK, `client.organization.api_keys.update` takes the key's ID, which starts with `apikey_`, as its first argument. Passing `status="inactive"` deactivates the key, and passing `name` renames it; a single call can carry both. The returned key has `id`, `name`, and `status`, so the script can confirm the result.

```python
import anthropic

client = anthropic.Anthropic()

api_key = client.organization.api_keys.update(
    "apikey_01Rj2N8SVvo6BePZj99NhmiT", status="inactive", name="New Key Name"
)

print(f"id: {api_key.id}")
print(f"name: {api_key.name}")
print(f"status: {api_key.status}")
```